# Design note: a multi-session computer use agent that signs in

**Context.** An agent works on a web application across several sessions, using the Claude API's computer use toolset (`computer_toolset_20260801`) with Claude Opus 5.5 to operate a sandboxed desktop. The application has a login page, and the tasks are mostly known ahead of time.

**Standing instructions go in `system`.** Including the computer use tool makes the API generate its own system prompt, similar to the tool use one, which informs the model that it can reach a sandboxed computing environment by invoking functions. That doesn't displace our text: the `system` parameter is respected and used in building the combined prompt. We put explicit tips there for the known tasks and for any problems that recur.

**Tasks are spelled out.** Each task is well defined, with instructions for every step. For interactions that repeat, the prompt includes example screenshots and tool calls showing a successful result.

**Credentials are tagged.** The username and password are supplied in the prompt inside XML tags:

```text
<robot_credentials>
username: demo-user
password: example-password
</robot_credentials>
```

Working inside an application that requires login raises the risk of bad outcomes from prompt injection. We review Anthropic's guidance on mitigating jailbreaks and prompt injections before handing over any credentials.

**Every session begins with verification.** End-to-end checks run when a session starts, in addition to after implementation work. An earlier session may have introduced a regression, and browser-based checks find regressions that a review of the code alone would miss.